**Q: I run our agency's firewall. Which hosts do users need so they can log in to Claude for Government and get responses in Claude Desktop?**

Plan for two separate clients, the app and the browser. For configuration and model inference, Claude Desktop reaches the Claude for Government service hostname that your agency received during onboarding.

Sign-in takes place in the user's default browser, not inside the app, and that browser has to reach three destinations:

- The same Claude for Government service hostname.
- The Claude for Government sign-in service, which is a separate host that your Anthropic representative provides.
- Your agency's identity provider.

A rule that opens only the service hostname therefore covers configuration and inference but misses two hosts that the browser needs for sign-in.